A small configuration change to a theater's ticketing integration turns into a failed deployment. The engineer pasted a newer chart address into the Helm command, and the log now says `this release runs chart 2.x, and this is chart 3.x`.

The integration uses an MCP tunnel in Claude Enterprise, and the setup error means that the running release and the chart in the command are different major versions. There are two ways forward.

- **Move to chart 3:** this chart has `tunnel` in its address. Follow the procedure "Upgrading from research preview" with a new `values.yaml`.
- **Stay on chart 2:** use the chart address with `mcp-tunnel`, whatever the install's name is, and leave `tunnel.connectTokenSecret` out of the values.

An engineer who only wants the small change can take the second path and run setup again.